**What does `strict: true` do on a tool definition?**

*I inherited a Claude API project, and a few of the tools have this field while others don't. Nobody left a comment. What is it for?*

That field turns on strict tool use. Each tool has an `input_schema` that describes the arguments it accepts, and Claude supplies those arguments in the `input` object of a `tool_use` block. Putting `strict: true` on a tool definition makes Claude's inputs for that tool follow its schema. The setting sits on the tool definition itself, which is why you see it on some of your tools and not others. Add it to the remaining definitions if you want their inputs to follow their schemas as well. A tool can still fail while running, so keep reporting those failures with `is_error: true`.